**Where the Claude Code installer writes files**

A permission failure during a Claude Code install names the path that couldn't be created or written, so it helps to know what each path is for. On Windows, everything goes under `%USERPROFILE%`, which your user can write to by default, and directory permission trouble is rare there. On macOS and Linux the install touches several places:

- `~/.claude/downloads/` receives the binary that the install command downloads.
- `~/.local/bin/` holds the `claude` launcher.
- `~/.local/share/claude/` keeps each downloaded version.
- `~/.local/state/claude/` holds lock files.
- `~/.cache/claude/` holds staged downloads.
- `~/.claude.json` is your global config file, in which the installer records the install method.
- A shell startup file such as `~/.zshrc` gains a `PATH` line when the installer prints `Added to PATH`.

Four environment variables move some of these locations when they are set in your shell:

| Variable | New location | Default it replaces |
| :- | :- | :- |
| `XDG_DATA_HOME` | `$XDG_DATA_HOME/claude/versions/` | `~/.local/share/claude/versions/` |
| `XDG_STATE_HOME` | `$XDG_STATE_HOME/claude/` | `~/.local/state/claude/` |
| `XDG_CACHE_HOME` | `$XDG_CACHE_HOME/claude/` | `~/.cache/claude/` |
| `CLAUDE_CONFIG_DIR` | `$CLAUDE_CONFIG_DIR/.claude.json` | `~/.claude.json` |

One Bash or Zsh loop creates whichever default directories are missing and reports whether you can write to each:

```bash
for dir in ~/.claude/downloads ~/.local/bin ~/.local/share/claude ~/.local/state/claude ~/.cache/claude; do
  mkdir -p "$dir" && test -w "$dir" && echo "writable: $dir" || echo "not writable: $dir"
done
```

It prints one line per directory, starting with either `writable:` or `not writable:`.